A backward-incompatible change can reach a .NET project that calls the Claude API without the major version number of its client library going up. This is part of the release policy for the official C# client. Its version numbers mostly track the Semantic Versioning 2.0.0 conventions known as SemVer, yet some breaking changes are allowed to appear in minor releases. The package covered by this policy is `Anthropic` on NuGet, the Anthropic C# SDK, so a developer shouldn't read a minor version bump there as a strict guarantee of zero breaking changes.